**The MCP `Tool` definition and its fields**

A tool definition in the Model Context Protocol (MCP), specification 2026-07-28, describes one tool that a server exposes. It includes these fields:

- `name`: the tool's unique identifier
- `inputSchema`: a JSON Schema defining the expected parameters
- `title` (optional): a human-readable name for display
- `description` (optional): a human-readable account of the functionality
- `icons` (optional): an array of icons for user interfaces
- `outputSchema` (optional): a JSON Schema of the expected output structure
- `annotations` (optional): properties describing tool behavior